Two servers matter to the Claude agent in a marina's berth-booking system: the one that publishes tide tables and the one that holds reservations. The Rust developer has already restricted the network of the place where the agent runs and now needs to name those two as reachable.

With Claude Managed Agents (beta), a limited-network environment takes a list of the hosts the agent needs. In the Rust SDK the list goes in `.allowed_hosts([...])` on `BetaLimitedNetworkParams::new()`, before that value is passed into the cloud config:

```rust
use anthropic::types::beta::environments::{
    BetaCloudConfigParams, BetaLimitedNetworkParams, EnvironmentCreateParams,
};

let network = BetaLimitedNetworkParams::new()
    .allowed_hosts(["tides.example.com", "berths.example.com"]);
let params = EnvironmentCreateParams::new("marina-env")
    .config(BetaCloudConfigParams::new().networking(network));
let environment_id = client.beta().environments().create(params).await?.id;
```

The host names above are placeholders for the marina's own. The list is part of the environment's parameters, not the agent's.